A security reviewer is handed an agent that reads screenshots and asks what happens if a web page displays text meant to hijack its instructions. The answer depends on how the screen-control tool is declared.

According to the computer-use-best-practices README in anthropics/claude-quickstarts, the Claude API runs computer-use-specific safety classifiers, including prompt-injection detection on screenshot content, only when the request declares the Anthropic-defined computer tool. A request that uses an explicit, developer-written tool schema, which is the demo's default, is on the generic safety path.

In that case the team must rely on its own prompt-injection mitigations. The README names three: the system prompt's instructions, isolation in a virtual machine, and the developer's own monitoring. The reviewer should therefore check the declaration first. In the demo, `CU_USE_HOSTED_COMPUTER_TOOL=true` switches to the Anthropic-defined one.